Sign-in succeeds every time, yet each request for phone data comes back refused. Priya, a backend developer at a logistics company, sees 401 on some calls and 403 on others, and she is puzzled because the authorization flow finished without an error.

The decision tree in the Zoom Phone preflight runbook, part of the partner-built Zoom plugin, names this case. When OAuth works but the API fails with 401/403, the runbook points to a scope mismatch or stale authorization. Scopes are the permissions the app holds.

Both causes connect to the runbook's App and OAuth step. That step asks whether the required Phone scopes are added, and whether the app was installed or re-authorized after scope changes. Priya compares the app's scopes with the Phone scopes her calls require, adds any that are missing, and re-authorizes the app.